# Setup review: one Google Cloud identity for Cloud Storage and Drive

**Proposal under review.** A team using Claude Tag wants to connect a single Google Cloud identity through federated agent access and have Claude read from both Cloud Storage and Google Drive. The plan says: "Add the Drive scope to the connection, and grant IAM permissions if we see 403s."

**Comment 1: the scope can't be added.** The token exchange for a Google Cloud identity requests `https://www.googleapis.com/auth/cloud-platform` every time, and there is no setting for a different scope.

**Comment 2: the Cloud Storage half is sound.** Google Cloud APIs accept that scope and leave the decision to IAM. If a call returns 403 because a permission is missing, grant it to the Google Cloud service account, or to the federated identity itself when the connection names no service account, and then ask Claude to try again. The same step on an AWS connection means granting the permission to the role, where it takes effect without a new sign-in.

**Comment 3: IAM grants won't open Drive.** The Google Drive API needs an OAuth scope of its own, as do the Calendar and Gmail APIs. They return 403 for insufficient scopes whatever IAM allows, which puts them out of reach of a federated connection. Drive must be connected another way.

**Comment 4: avoid host overlap.** If the channel receives both the separate Drive connection and the federated connection, keep the two from covering the same host.

**Requested change.** Keep the federated identity for Cloud Storage and plan a separate connection for Drive.